Equipping a Claude Managed Agents (beta) agent with the agent toolset in Rust happens in two steps: build the toolset, then attach it while defining the agent. A setting for one tool is passed to `.add_config(...)`, and a default for the toolset is passed to `.default_config(...)`. The starting point is `BetaManagedAgentsAgentToolset20260401Params::new()` from `anthropic::types::beta::agents`, and `.add_tool(...)` does the attaching.

```rust
let toolset = BetaManagedAgentsAgentToolset20260401Params::new()
    .add_config(BetaManagedAgentsWebSearchToolConfigParams::new().enabled(false));
let params = AgentCreateParams::builder()
    .name("Coding Assistant")
    .model("claude-opus-5-6")
    .build()
    .add_tool(toolset);
```